A platform team keeps merging broken Claude Code plugin files, and nobody notices until a developer tries to load them. Hannah, who owns the build pipeline, wants an automatic check on every pull request.

The shell command `claude plugin validate` is built for that:

```bash
claude plugin validate <path> [options]
```

It validates a plugin manifest, a marketplace manifest, or the skills, agents, and commands in a directory. The `<path>` is either a manifest file or a directory, so Hannah can name a whole plugin folder:

```bash
claude plugin validate ./my-plugin
```

The command exits with a code that a CI job can act on: `0` when validation passes, with or without warnings, `1` when it fails, and `2` when the validator itself hits an unexpected error.